When someone is writing marketing content of any kind, or wants headline options, calls to action, copy optimized for search engines (SEO) or formatting suited to a particular channel, the skill intended for the job in Anthropic's marketing plugin is `content-creation`. The plugin is part of the anthropics/knowledge-work-plugins repository. The metadata at the top of the skill's SKILL.md file includes this line:

```yaml
user-invocable: false
```